A freelance translator remembers that an agency posted him a long contract sometime in the spring. He cannot recall the exact day, and he would like the main points before he reads every page.

His post is digitized by LegalZoom Virtual Mail, so LZ Virtual Mail, its listing in the Claude Marketplace, suits the job. It lets him search for specific items in Claude, and mail can be found by sender, recipient, date, status, tag or content. The agency's name works as a sender search, and a phrase he remembers from the contract works as a content search. Once the item turns up, he can ask Claude to read or summarize the scanned document. On other days he can simply ask about new or unread mail. A LegalZoom Virtual Mail account is required.